A local session transcript read through the Claude Compliance API can open with an empty message instead of the session's first turns. This happens when the session straddles the child organization's retention boundary. Retention is applied on the read side, so `GET /v1/compliance/apps/sessions/local/{local_session_id}/messages` withholds every turn that falls at or before the boundary. However many turns are withheld, a single message at the start of the session replaces them. That message is the `content_unavailable` placeholder, and it carries `reason: "retention_elapsed"`.